"Net current state" is a table in the Mode 1 (summary of all changes) output of the amendment-history skill, from the commercial-legal plugin in Anthropic's claude-for-legal repository. It has four columns: Provision, Current position, §Ref and Last changed.

```markdown
| Provision | Current position | §Ref | Last changed |
|---|---|---|---|
| [clause] | [plain English summary] | §[X.X] | Amendment N, [date] |
| [clause] | [unchanged from base] | §[X.X] | Base agreement |
```

Last changed gives the amendment and its date, or the base agreement when the clause is unchanged.